`daily-production-report`, a skill in the Claude for Manufacturing plugin, lists in its description the requests it is meant to handle. They are "morning report," "production report," "how did we do yesterday," "what's our OEE," "downtime report," "what's late," and "what do I take into the production meeting." OEE here means overall equipment effectiveness, which the report breaks into availability, performance and quality.